**How much more does the one-hour prompt cache cost to fill than the five-minute one on Claude Haiku 5.5?**

A cache write is the charge for storing prompt content in the prompt cache, and Claude Haiku 5.5 prices it by both cache duration and prompt length. Prices are per million tokens (MTok):

| Prompt length | 5-minute cache write | 1-hour cache write |
| :--- | :--- | :--- |
| Up to 100,000 tokens | $0.125 / MTok | $0.20 / MTok |
| Over 100,000 tokens | $0.625 / MTok | $1 / MTok |

The 1-hour write is 1.6 times the 5-minute write in either row. Prompt length makes the larger difference: for prompts over 100,000 tokens, both write prices are five times their shorter-prompt counterparts.